The morning after a release, a QA tester named Rui faces a pile of new bug reports. Before anyone fixes anything, he has to work out what kind of problem each report describes and which ones matter most.

The Atlassian MCP plugin for Claude Code includes a skill aimed at that sorting step:

```
/triage-issue
```

According to the plugin's Claude marketplace listing, `/triage-issue` categorizes and prioritizes issues. Categorizing answers Rui's first question about the kind of problem, and prioritizing answers his second about order of importance. The plugin connects Claude Code to Atlassian Cloud products including Jira, where Rui's team keeps its reports, so he connects his Atlassian Cloud account before using the skill. The same plugin also lets him create and manage issues through natural language commands.